**Q: I log token counts from each Claude response already. Could I record the geography that served the request in the same log line?**

Yes, it comes back in the same object. The `usage` object of a Messages API response includes an `inference_geo` field that shows where model inference actually ran, next to the token counts:

```json
{
  "usage": {
    "input_tokens": 25,
    "output_tokens": 150,
    "inference_geo": "us"
  }
}
```

With the Anthropic Python SDK, read it from the response that `client.messages.create` returns:

```python
print(f"Inference geo: {response.usage.inference_geo}")
```

The response field shares its name with the request parameter, but their jobs differ. The request's `inference_geo` (supported on Claude 4.6 and later models) says where inference should run, and `usage.inference_geo` reports where it did.